**Putting everything on hold for two weeks**

Before a long vacation, Sofia, a sales analyst, starts switching off Claude's scheduled jobs one by one so that nothing runs while she is away.

One setting covers the whole Cowork project. If the organization deploys Claude Desktop with its own model provider and has turned on the project coordinator, she can open the project's settings, choose **Advanced**, and then choose **Pause project**. Claude stops its work in the project, and its scheduled tasks and reminders wait.

On her return she chooses **Resume**, and overdue items are treated in two ways. A one-time task whose time passed more than a day ago is turned off instead of running late, so a one-time export set for her first week away won't run. A reminder that Claude set in a thread still comes, late.